**Q: I assumed tool filtering belongs inside the server entry, next to the URL and token. Is that how Claude's MCP connector works?**

No. In this beta Messages API feature, the `mcp_servers` entry defines connection details, while an MCPToolset in the `tools` array decides which tools are enabled and how they are configured. The two are linked by name, as in this Python SDK call:

```python
client = anthropic.Anthropic()

response = client.beta.messages.create(
    model="claude-opus-5-6",
    max_tokens=1000,
    messages=[{"role": "user", "content": "What tools do you have available?"}],
    mcp_servers=[
        {
            "type": "url",
            "url": "https://example-server.modelcontextprotocol.io/sse",
            "name": "example-mcp",
        }
    ],
    tools=[{"type": "mcp_toolset", "mcp_server_name": "example-mcp"}],
    betas=["mcp-client-2025-11-20"],
)
```

The API enforces that link: `mcp_server_name` must equal the name of a server defined in `mcp_servers`.